Before approving an upgrade, a release manager named Tomasz wants to read what changed between two versions of a C# library his team uses to work with Claude. He opens the changelog at the top level of anthropics/anthropic-sdk-csharp and finds no versions or release notes at all, just a list of names.

Nothing is broken. The repository is a workspace containing multiple Anthropic C# SDK packages, and each package maintains its own changelog. The top-level changelog only lists the packages; release notes and version history live in the individual ones.

Tomasz checks which packages his project references and reads the matching changelog for each. If the project references `Anthropic` and `Anthropic.Vertex`, he reads two: one for the core SDK and one for the Vertex AI provider. The same holds for `Anthropic.Bedrock`, `Anthropic.Foundry`, `Anthropic.Aws`, `Anthropic.GoogleCloud` and `Anthropic.Mcp`.